`.claude/settings.json` holds the guardrails in Anthropic's Claude Code Migration Kit (GitHub repository anthropics/code-migration-kit-with-claude-code). In Run 2 of the kit's own test runs, the C → Rust port of the expression parser tinyexpr on 2026-06-11, the file was never installed and nothing checked for it, so the guardrails were silently absent for the whole run. The kit's RUN-NOTES.md lists this among 13 findings about the kit from that run, all since fixed. Prompts 03 and 04 now verify the file and refuse to fan out without it.